Dmitri built an internal chat window on top of Claude Code's SDK. His interface had `replayUserMessages` enabled and drew the conversation from the events it received. He also wanted queued commands to appear in that view, and he had been keeping a separate list of them in his own code.

Claude Code 2.1.19 (January 23, 2026) added an SDK change that fit this need: `queued_command` attachment messages were replayed as `SDKUserMessageReplay` events. Dmitri could handle `SDKUserMessageReplay` events in his event loop and display the queued commands from there, in place of his side list.

The replay carried one condition. It applied when `replayUserMessages` was enabled, so the addition concerned SDK applications that had that option turned on.